When a person asks Claude "which is better", writes "X vs Y", or requests a gadget comparison, the Gadget Flow plugin has a skill meant for that request. It lays out no fewer than two and no more than five Gadget Flow products next to one another, covering five points: specifications, site score, brand, availability and price. That skill is named compare-gadgets.